**Reviewing a pull request that stuffs all sorts of things into a user profile's `metadata`. The author says CMEK makes that fine. Should I approve?**

Push back if any of it is sensitive personal data, because the author's premise is wrong. On Claude Platform, user profile fields such as `name` and `metadata` are encrypted with Anthropic's key, even in an organization that uses customer-managed encryption keys (CMEK). Your key doesn't encrypt them. Anthropic's guidance is direct: don't store sensitive personal data in profile `metadata`. User profiles still work under CMEK, so the feature can stay in the design. Ask the author to remove the sensitive values from `metadata` before you approve.